**Getting more than ids from a Jira Cloud search**

Search results that hold nothing but `id` mean that `fields` was left out, since that is its default; always pass it. Two other rules apply to the same request: write `expand` as one comma-delimited string instead of an array, and give the `jql` query (JQL is Jira's issue query language) one or more filter clauses so that it is bounded. The body may also carry `maxResults`, `nextPageToken`, `properties`, `fieldsByKeys` and `reconcileIssues`. These points, from the `jira-api` skill of Anthropic's Jira plugin in anthropics/claude-tag-plugins, describe `POST /rest/api/3/search/jql`.